**Q: No `409` came back when I updated a Claude Tag Bundle's instructions. Does that prove nobody else changed them since I read them?**

No. A `409` conflict error can occur when another caller changes the same Bundle's instructions, or the same setting, while your request is running. It doesn't cover the gap between your read and your write.

When two changes happen one after the other, the last write wins. Claude Tag API requests take no precondition, so the API can't reject your write on the grounds that the value moved after you read it. If someone edited the instructions in that gap, your write replaced their edit. This applies to the Claude Tag API beta, available to Claude Enterprise organizations only.